**Q: Found a safety report naming both Fable 5.2 and Mythos 5.2. Is there a separate one for just Fable?**

You found the right document. Claude Fable 5.2 and Claude Mythos 5.2 share a single system card, which reports the safety evaluations and deployment decisions for both models. The two are closely related: Claude Mythos 5.2 offers the same capabilities as Claude Fable 5.2 and shares its specifications and pricing, but it's available only to organizations verified through Anthropic's verification programs, such as the Cyber Verification Program. If you use only `claude-fable-5-2`, the joint system card is still the one to read for its safety evaluations.